An intern at a recruiting agency has one piece of news to share in four places: the company blog, LinkedIn, Twitter/X and a marketing email. His first instinct is to paste the same paragraph everywhere.

The tone-by-channel guide in the brand-review skill, part of Anthropic's Marketing plugin, recommends a different tone for each while the brand voice stays the same:

- Blog: informative, conversational, educational, as in "Let's walk through how this works and why it matters for your team."
- LinkedIn: professional, thought-provoking, concise, as in "Three things we learned from running 50 campaigns this quarter."
- Twitter/X: punchy, direct, sometimes witty, as in "Your landing page has 3 seconds. Make them count."
- Email marketing: personal, helpful, action-oriented, as in "We put together something we think you'll find useful."

He writes four versions, each matched to its channel's description.